**Q: Am I right that Spotify's Honk can run builds on Macs as well as Linux?**

That's correct. Honk, Spotify's agent built on the Claude Agent SDK, can run verification such as CI (continuous integration) builds, and it can run them on both Linux and macOS. Niklas Gustavsson, Spotify's Chief Architect and VP of Engineering, called this ability to verify one of the most important tools that the agent has access to.

He singled out macOS as particularly important to Spotify, because iOS development, for example, needs macOS builds. Gustavsson described the setup in an Office Hours conversation with Boris Cherny, creator of Claude Code at Anthropic.